Imagine an ID taken from a chat message's `generated_files` array, stored, shortened along the way, and later sent to `/v1/compliance/apps/chats/generated-files/*` in the Claude Compliance API. The endpoint is correct, since it accepts every ID in that array, so a 400 about the ID's format points to damage in the value. Go back to the response that supplied the ID and copy it again. The same reasoning holds on `/v1/compliance/apps/chats/files/*`. The messages involved start with `Invalid claude_gen_file_id format` and `Invalid claude_file_id format` respectively.